**Q: On Windows 10, `claude mcp list` prints `√` next to my server instead of the `✔` I've seen elsewhere. Is that a different status?**

It's the same status drawn with a different character. Some legacy Windows consoles, including the default console on Windows 10, don't support the Unicode glyphs that Claude Code uses for Model Context Protocol (MCP) server status. On those consoles, `√` takes the place of `✔` and `×` takes the place of `✘`.

Read them the same way. A `√` beside `Connected` means the server is ready to use, and a `×` beside `Failed to connect` means the server didn't respond, just as `✘ Failed to connect` does in other terminals.